**Administrative roles and the Admin API in Claude Enterprise**

Administrative roles, such as owner and membership admin, are assigned in claude.ai organization settings. The Admin API cannot grant them in a Claude Enterprise organization. It also cannot modify or remove a member who holds one. What the API does assign is limited to two roles, `user` and `managed`, and it assigns them at two moments: when an invite is created and when an existing member's role is updated.